**Streaming a child thread with previews in Python**

*Have `child_thread` from my Claude Managed Agents session. What's the Python call for live text, and which fields do I read?*

Call `client.beta.sessions.threads.events.stream` (beta) with the thread ID first and `session_id` as a keyword:

```python
with client.beta.sessions.threads.events.stream(
    child_thread.id,
    session_id=session.id,
    event_deltas=["agent.message"],
) as stream:
    for event in stream:
        match event.type:
            case "event_delta":
                print(event.delta.content.text, end="")
            case "agent.message":
                print()
                for block in event.content:
                    if block.type == "text":
                        print(block.text, end="")
                print()
            case "session.thread_status_idle":
                break
```

Each preview fragment lives in `event.delta.content.text`. Those fragments are a best-effort display aid. The authoritative text comes from the buffered `agent.message`, in the `event.content` blocks whose type is `text`.